**Q: My script handles `error_max_turns`, prints my message, and then crashes with an exception anyway. Is that an SDK bug?**

It's intentional. In the Claude Agent SDK, a single-shot `query()` call yields the error result message and then raises (Python) or throws (TypeScript). Wrap the message loop in a try block so the script exits cleanly when a limit is hit. In Python, inside an async function:

```python
try:
    async for message in query(
        prompt="Find and fix the bug causing test failures in the auth module",
        options=ClaudeAgentOptions(max_turns=30),
    ):
        if isinstance(message, ResultMessage):
            print(message.subtype)
except Exception as error:
    print(f"Session ended with an error: {error}")
```

The handler also covers a second case. Connection or process failures yield no result message at all, so your subtype branches never run and the exception is the only place the failure appears.